Ravi, a data scientist, reruns his agent notebook many times a day. Each pass leaves behind a finished session, an environment and an open database connection, and he wants a last cell that tidies everything up.

The Claude Cookbook's MongoDB Atlas example for Claude Managed Agents ends with three Python calls. It archives the session, then the environment, and finally closes the MongoDB connection. Here `client` is the SDK client, `session` and `environment` are the objects used for the run, and `mongo` is the `pymongo` connection.

```python
client.beta.sessions.archive(session.id)
client.beta.environments.archive(environment.id)
mongo.close()
```

The agent itself is left alone in this cleanup. Agents are reusable across runs, and archiving one is optional and permanent. Any read-back of decisions from the database comes earlier in the notebook, while the connection is still open.